Sub-agents in Anthropic's openshell-policy quickstart share the sandbox, the token and the policy of the session they belong to. A Claude Managed Agents session that coordinates other agents is refused in the same way as one with web tools, which is turned away at admission unless its profile accepts them. The README's advice is to give different trust levels different sessions and profiles, a profile being the definition of one kind of agent.